**`!fork` syntax in Claude Tag? Same channel vs. a different one.**

Claude Tag (Claude in Slack) accepts `!fork` in two forms:

```text
@Claude !fork <prompt>
@Claude !fork #channel <prompt>
```

The first form names no channel, so the new thread opens in the channel you're already in. The second form names a channel, and the conversation continues there. For that one, select the channel from Slack's `#` autocomplete; it must be public, with both you and Claude as members.

Either way the prompt is required, and you send the command from inside a public-channel thread that Claude is part of.